# Briefing: Matching Listener Classes to a Zoom Windows SDK Version

**Subject.** How to confirm that an app's listener classes fit the Zoom Windows Meeting SDK version it builds against, following the build-errors guide in the Zoom plugin for Claude (Anthropic's knowledge-work-plugins repository).

**The risk.** Required methods may differ between SDK versions, and the guide advises always checking the headers of the specific version in use. Pure virtual methods, marked `= 0`, can be listed with:

```bash
grep "= 0" SDK/x64/h/meeting_service_interface.h
```

**Reference counts for v6.7.2.26830.** The guide records these totals for that release:

| Interface | Required methods |
|---|---|
| `IMeetingServiceEvent` | 9 (8 + 1 WIN32-specific) |
| `IAuthServiceEvent` | 6 (5 + 1 WIN32-specific) |
| `IZoomSDKRendererDelegate` | 3 |

**Writing the overrides.** Parameter types and `const` qualifiers have to be identical to the base class. The names given to parameters make no difference.

**Symptoms to expect.** A class that skips one of the `= 0` methods produces "cannot instantiate abstract class". An "incomplete type" error is a separate problem: only a forward declaration of the type is visible, so the header with its full definition has to be included.

**Rebuilding.** From git bash, `//t:Rebuild` makes MSBuild do a clean rebuild, and the `.vcxproj` path can be written with forward slashes or backslashes. In cmd.exe or PowerShell, the project is built with normal Windows paths and single-slash switches such as `/p:Configuration=Release /p:Platform=x64`.